**Where do consensus numbers and the report's own forecasts go in the S&P Global earnings preview?**

They go in one place, the Consensus Estimates Table on page 2. In the `earnings-preview-single` skill this is a single table, labeled as a figure, with four columns: Metric, Consensus, Our Estimate and y/y Change (the year-over-year change). Its rows are Revenue, EPS, Gross Margin and Operating Income, plus 2-3 company-specific KPIs that the Street cares about for that company, such as comp sales, eCommerce growth or membership revenue. The skill makes this the only guidance and estimates section and says not to repeat estimate data elsewhere in the report.